**The reminder works, but git refuses**

Gabriel built a minimal container image for his session hosts and added the script that tells Claude to commit and push. The prompt appears, yet nothing gets committed or pushed.

His hosts are Claude Code self-hosted runners, part of self-hosted environments, in public beta on Team and Enterprise plans. The script is a Stop hook, which runs when Claude finishes responding. It only prompts Claude, so two other things must be in place for the commit and push to work:

* **A git identity.** Gabriel sets `user.name` and `user.email` in the runner image, or starts the runner with `--configure-git`.
* **Push credentials.** He uses Anthropic-managed git, or supplies credentials through git config shipped in the image.

The hook prompts at most once per turn, and the turn ends even when the commit or push fails. Git's error in the session tells him what to fix.